The `policy-diff` skill, part of the regulatory-legal plugin in Anthropic's claude-for-legal repository, tells Claude to read the matched policy and write a comparison block for every direct or indirect hit, meaning every requirement that a policy covers explicitly or through a related topic. The block follows this template, with the owner taken from the policy library index:

```markdown
### Requirement [N]: [name]

**New rule requires:** [requirement]

**Our policy ([name], last updated [date]) says:**
> "[relevant excerpt]"

**Gap:** [None — policy already covers this | Partial — policy addresses X but not Y | Full — policy contradicts or doesn't address]

**Change needed:** [specific — "add a paragraph on X" not "update the policy"]

**Policy owner:** [from index]
```